**Is the prebuilt toolset all-or-nothing?**

*I read `agent_toolset_20260401` as a bundle: take every tool or take none. Is there really no way to drop a couple of them?*

You can drop individual tools. The `agent_toolset_20260401` tool type, which enables the prebuilt tools in Claude Managed Agents (beta), accepts a `configs` list. Each entry identifies a tool by `name` and switches it off with `enabled` set to false. This Python example removes web search and web fetch:

```python
from anthropic import Anthropic

client = Anthropic()

agent = client.beta.agents.create(
    name="Script Writer",
    model="claude-opus-5-6",
    system="You write short Python scripts.",
    tools=[
        {
            "type": "agent_toolset_20260401",
            "configs": [
                {"name": "web_search", "enabled": False},
                {"name": "web_fetch", "enabled": False},
            ],
        },
    ],
)
```